An on-call engineer named Kwame wants his pager to fire when his organization's external key fails on the Claude API, and to clear when it recovers. He needs the exact names to subscribe to.

An organization webhook endpoint, created in beta with `POST /v1/organizations/webhooks`, receives the event types listed in its `enabled_events` array. Seven are accepted:

- `external_key.failed`
- `external_key.recovered`
- `external_storage.failed`
- `external_storage.recovered`
- `user_profile.enforcement_action_opened`
- `user_profile.enforcement_action_resolved`
- `user_profile.program_status_updated`

Kwame lists `external_key.failed` and `external_key.recovered`; at least one type is required. His request must send `anthropic-beta: webhooks-2026-10-07`. Anthropic turns the feature on for each organization, and it is not available where HIPAA readiness is enabled.